An AI agent that needs to explore the users, segments, messages, templates and analytics held in OneSignal's customer engagement platform can do so through a connector in the Claude marketplace. The listing says that agents get direct access to the platform and names exploring those five things among their abilities. The connector that provides this access is the OneSignal MCP server, with MCP standing for Model Context Protocol.